A cosmetics group has acquired a smaller brand, and a developer pastes workspace IDs from the brand's old notes into the group's tool for configuring Claude in Slack. The IDs were copied exactly, yet each request returns `404`.

A correctly typed ID can still fail in the Claude Tag API, a beta for Claude Enterprise organizations. The API answers `404` when an ID names something that wasn't found, and also when it names something that isn't your organization's. A third case applies to Slack Enterprise Grid: the ID of a Grid workspace that isn't set up yet returns `404` too. The ID at fault can be in the request's path, body or query.

To confirm that an ID is the problem, the developer lists workspaces with the same key and headers and no filter. A `200` there means that the IDs in the failed request need correcting.